Each month, Yuki's car dealership starts a round of service-reminder calls in Zoom Contact Center, and each round needs its own roster of people to phone. She wants her integration to set up a fresh roster, revise it when plans change, drop the old one and show which rosters exist.

Zoom calls these campaign contact lists, and the Zoom plugin's classic OAuth scopes reference in anthropics/knowledge-work-plugins gives them two scopes, which are named permissions tied to particular APIs. `contact_center_outbound_campaign_contactlist:read:admin` covers Get a campaign contact list and List campaign contact lists. `contact_center_outbound_campaign_contactlist:write:admin` is described only as "Create campaign contact list", yet its associated APIs go further: Create a campaign contact list, Update a campaign contact list and Remove a campaign contact list. Yuki requests the read scope for the display and the write scope for the other three tasks.